A project still built on a 4-series Claude model can get automatic summaries of older context at a token threshold if its model ID is on the supported list. The qualifying IDs are `claude-haiku-4-5-20251001`, `claude-sonnet-4-6`, `claude-opus-4-6`, `claude-opus-4-7` and `claude-opus-4-8`. The Claude Platform feature these five models work with is threshold compaction, which is in beta.